The Claude Batch API supports `inference_geo`, the parameter that controls where model inference runs on Claude 4.6 and later models. The value is set per request: each request in a batch can specify its own. One request can use `"us"` for US-only inference while another in the same batch uses `"global"`, which lets inference run in any available geography.